# Questions and answers: what skills does Claude Code call for?

These answers report the views of Vulcan Technologies' leaders and of Anthropic, as published in Anthropic's November 17, 2025 article on Y Combinator startups. Claude Code is Anthropic's agentic coding tool, and Vulcan is a startup working on regulatory complexity.

**Who can use Claude Code well, according to Vulcan's CEO?**
Tanner Jones said: "If you understand language and you understand critical thinking, you can use Claude Code well."

**Does a humanities education help?**
Jones thought there "might be some marginal benefit," because language is the medium through which people communicate with AI. Someone with a great command of language who is good at well-organized ordinal lists, nested bullet points and well-thought-out processes may, in his view, write prompts that execute better.

**What record did Jones point to at his own company?**
By his account, Vulcan needed four months to secure state and federal government contracts and raise an $11m seed round. Only one of its three founders was "properly technical." Jones credited Anthropic's tools and said none of it would have been possible without them.

**How did the work change for the trained engineer on the team?**
CTO Christopher Minge said it felt a little like having a co-worker at Google who receives all his ideas and tasks and makes mistakes frequently. His role, as he put it, "is delegating to several Claude Code instances and getting good at checking for common mistakes and communicating ideas effectively."

**What did Anthropic conclude?**
Looking across Vulcan, HumanLayer and Ambral, the article said that clear thinking, structured problem decomposition and effective collaboration with AI are the new competitive advantages. The traditional barriers giving way to them are technical expertise, team size and development time.